**Q: My OpenShell sandbox stopped once the Claude Managed Agents session went idle. I think I can still read the agent's answer and wake the sandbox by messaging the session. Is that so?**

Yes to both. In the NVIDIA OpenShell quickstart in `anthropics/claude-quickstarts`, this command lists the agent's messages, where `$session` holds the `sesn_...` session ID:

```sh
ant beta:sessions:events list \
  --session-id "$session" \
  --type agent.message \
  --transform 'content.#.text' \
  --format yaml
```

A follow-up message goes out as a `user.message` event, with your text in place of the `...`:

```sh
ant beta:sessions:events send \
  --session-id "$session" \
  --event '{type: user.message, content: [{type: text, text: "..."}]}'
```

If the `on-work.sh` script has already stopped the sandbox, the message restarts it, and the terminal running `start.sh` prints `(restarting)`.